**Q: We installed `prior-auth-review` back in v1 of Claude for Healthcare. I heard the old plugins were already removed. True?**

Not yet. The v1 per-skill and per-server plugins of Claude for Healthcare remain installable, but they are deprecated aliases that resolve into the single `healthcare` plugin. The seven names are `prior-auth-review`, `fhir-developer`, `clinical-trial-protocol`, `cms-coverage`, `icd10-codes`, `npi-registry` and `pubmed`.

The README of the anthropics/healthcare repository tells users to switch to `healthcare@healthcare`, because the aliases will be removed in a future release. The install commands for the single plugin are:

```bash
/plugin marketplace add anthropics/healthcare
/plugin install healthcare@healthcare
```